Since We Last Met, Document status and Prior-year tax look-back are the second, third and fourth sections of the brief from the estate-and-tax-brief skill in Anthropic's Claude for Financial Advisors plugin. Since We Last Met recaps what was discussed and what has been actioned. Document status lists the key estate documents, whether each is signed/executed, and any observations internal to a document. The Prior-year tax look-back attributes each figure to the return or report it came from and shows rates alongside their tax dollars and income basis.